A large Claude organization data export, which Primary Owners of Team and Enterprise plans can request, may split its list of artifacts across several ZIP files. Each ZIP file should be unzipped into a folder of its own. The reason is that the parts may overwrite each other if they are extracted into the same place.